Kwame starts long test runs and walks away from his desk. He has one concern: when a run finishes and a message lands in the conversation, text that looks like "yes, go ahead" could be treated as his approval although he typed nothing.

Claude Code addressed this in its background task notifications, the messages about tasks running in the background. Claude Code 2.1.205, released July 8, 2026, changed these notifications to state explicitly that no human input has occurred. The purpose was to prevent fabricated in-transcript approvals, meaning approvals that appear in the conversation record without a person having given them, from being acted on.

The wording is part of the notification itself. Kwame can run `claude --version` to check that his installation is 2.1.205 or later and so includes the change.